**I'm new to Claude Managed Agents and my custom tool event says `"evaluated_permission": "ask"`. Who is being asked, and when may I execute the tool?**

Your application is being asked. In the Managed Agents beta, it first approves or denies the call with a `user.tool_confirmation` event, putting the tool call's event ID in `tool_use_id` and setting `result` to `"allow"` or `"deny"`. Run the custom tool only if you approved it, then send the result. An approval in the Python SDK looks like this:

```python
client.beta.sessions.events.send(
    "sesn_011CZkZAtmR3yMPDzynEDxu7",
    events=[
        {
            "type": "user.tool_confirmation",
            "tool_use_id": "sevt_011CZkZbMpR8aS3Wtv5Yq2Ln",
            "result": "allow",
        },
    ],
)
```

If you deny the call, leave the tool unexecuted. An optional `deny_message` tells the agent why it was rejected.